# Decision guide: when and where to send an async tool's output

On the Claude Messages API, an async tool call is one that your application first answers with a running result (`status: "running"`). Further `tool_result` blocks for it are late results. Work through these questions for each tool and each piece of output.

**Will the tool return `tool_reference` blocks?**
Then don't answer that call with a running result. Those blocks are barred from running and late results alike. Let the tool finish, and return them in one final result as the first result of the call. Other content follows the usual `tool_result` rules.

**Is a request in flight?**
If so, hold the output until the response comes back, and include it in the message after that response.

**Has Claude responded since this call's previous result?**
If not, the new result can't go yet. Two results for one call require a response from Claude in between. Adding another `user` message is no substitute, because the API merges `user` messages that are adjacent.

**What did Claude's last response do?**

| Last response | Placement of the late result |
| --- | --- |
| Called tools | In the `user` message that answers those calls |
| Ended the turn and wasn't empty | Can be a `user` message with nothing else in it |
| Ended the turn but was empty | The late result can't simply be the whole message |

A response containing a server tool call or MCP connector call that has no result yet is a separate case that this table doesn't cover.

**Are you about to prune history?**
Leave a running call and all of its results in `messages`. After it ends, the call and its first result must remain whenever a later result of that call is still there.